**Moving from Mythos 5.1 to 5.2: is it just the model string? We also run an advisor.**

On the Claude Messages API, the first step is the ID change:

```python
model = "claude-mythos-5-1"  # Before
model = "claude-mythos-5-2"  # After
```

Your advisor needs attention as well. With the advisor tool, which is in beta, the model handling the request is the executor and the advisor has a `model` setting of its own. When Claude Mythos 5.2 is the executor, set the advisor's `model` to `claude-mythos-5-2` or `claude-fable-5-2`. An advisor left on Claude Mythos 5.1 or Claude Fable 5.1 gets a 400 error. Confirm that your organization has access before switching, since Claude Mythos 5.2 is limited to organizations verified through Anthropic's verification programs.